**Where the EFS rules for each classification are set out**

"Requirements for promptable and non-promptable offerings" is the Claude Platform topic that holds the rules for Enterprise Frontier Safeguards (EFS). It applies according to an offering's classification. A promptable offering takes open-ended instructions from end customers (your own customers) and returns open-ended output, while a non-promptable one reliably limits either or both. The classification sets two things: which end customers you can serve and how many user profiles you need. Builders offering EFS on a cloud platform, including Claude Platform on AWS, should start with these requirements.